**Q: Our lab runs long analyses. Am I right that the paid seat on Anthropic's plan for scientists keeps everything in the free one and mainly adds capacity?**

Yes. On the Claude Team plan for scientists, a Premium seat includes everything in the free Standard seat and adds two things: 5x more usage, to which extra usage limits apply, and higher limits for long-running analyses. It costs $15 per month under promotional pricing, compared with a regular price of $100 per month. The $15 rate is offered to verified research groups for 12 months, is not guaranteed because availability is limited, and does not include applicable tax.